**Why console-managed Claude Code might bypass the gateway or not start**

Claude Code in the terminal, managed from the Enterprise Admin Console, may ignore the organization's gateway or base URL and fall back to whichever provider and credentials the computer has set. With no provider set there, it doesn't start. Where the organization uses a cloud provider without a base URL, the developer has to bring credentials of their own. These outcomes follow when a script fails the file checks that Claude Code makes before running it, specifically the console's **Helper script** on the **Connection** page.